Two deliveries of one Claude Managed Agents webhook event can show different header times while the `created_at` field in the body records when the event itself occurred. An activity timeline should be built from `created_at`. The header time changes because Anthropic re-stamps it for every attempt, which keeps a retried delivery from failing the SDK's freshness check of roughly five minutes. The header in question is `webhook-timestamp`, sent alongside `webhook-id` and `webhook-signature`.